Suppose a Claude Desktop request for the model provider's Auto mode review gets a `400`, `403` or `422` through an LLM gateway, or a `500` or `502` lacking a `request-id` header, and the resend without the review succeeds. Review then passes to Claude Code's built-in safety check, announced by a card or notice. A missing result, or a provider saying it doesn't run or has disabled the review, triggers the same handover. This lasts only until the built-in check ends. In organizations where Anthropic ended it early, Code sessions get no handover for a missing result or a review request that the gateway or provider refuses.